**Q: `capabilities.code_execution` in the Models API: that just means "this model has the sandbox," correct?**

Not quite. The top-level `capabilities.code_execution` value in the Claude Models API reports something more specific: whether code running inside the code execution tool can call the other tools you included in the request. That is the behavior behind programmatic tool calling, where Claude's code invokes your tools from within the sandbox.

So read it when your design depends on sandboxed code reaching your request's other tools. If all you want to know is whether a model accepts the code execution tool, this value should not be used. That answer lives at `capabilities.server_tools.code_execution.supported`, which you can check before sending a request.